**How to submit a Message Batch with a beta feature in Java**

This procedure is for the Claude Java SDK and uses the `output-300k-2026-03-24` beta as its case. On supported models, that beta lifts the `max_tokens` ceiling for batch requests to 300,000.

1. **Check the model.** Claude Opus 5.6 and Claude Sonnet 5.6 do not support `output-300k-2026-03-24`. Pick a model that does.
2. **Switch the client path.** Call `client.beta().messages().batches()` in place of `client.messages().batches()`.
3. **Change the import.** The params class is still called `BatchCreateParams`, but the one for the beta path comes from `com.anthropic.models.beta.messages.batches`.
4. **Turn the beta on at batch level.** Call `.addBeta(...)` on the outer `BatchCreateParams` builder. It does not belong on `Request.Params`, the builder that describes one request.

```java
import com.anthropic.models.beta.messages.batches.BatchCreateParams;

// supportedModel: the ID of a model that supports this beta
var batch = client.beta().messages().batches().create(BatchCreateParams.builder()
    .addBeta("output-300k-2026-03-24")
    .addRequest(BatchCreateParams.Request.builder()
        .customId("request-1")
        .params(BatchCreateParams.Request.Params.builder()
            .model(supportedModel)
            .maxTokens(300000L)
            .addUserMessage("Write the full reference manual")
            .build())
        .build())
    .build());
```

Note where the two settings land. The token limit, `.maxTokens(300000L)`, is part of the individual request's params, while the beta name is attached one level up, beside `.addRequest(...)`. The variable `supportedModel` is a placeholder for your own model ID, and `"claude-opus-5-6"` would be a wrong value for it here.